Both essential and nonessential telemetry default to on when Claude Desktop runs with no bootstrap server, the hosted endpoint that supplies per-user configuration. That default matters during an outage, when you deploy a temporary device profile that switches `bootstrapEnabled` to `false` and the app takes its settings from the profile. Include two keys in that profile, each with the value `true`: `disableNonessentialTelemetry` and `disableEssentialTelemetry`.